At its default value, `scheduler.max_concurrent_turns` gives a self-hosted Claude Managed Agents server room for up to 128 workflow agents at once on top of its 128 other turns. Workflow agents are those that a dynamic workflow script starts. Dynamic workflows are in beta and let an agent tackle a large task by scripting many agents and combining their results. Because the workflow agents are counted in addition to the other turns, they don't reduce the number of other turns that the server can run.